The Zoom plugin's team-chat skill lists account scope as a pitfall of slash commands built with the Zoom Chatbot API. Its wording is: "Commands are account-scoped; make sure you're testing in the right account." The warning applies to commands that users run in Zoom Team Chat and that are configured on a Zoom Marketplace app. The Zoom plugin is a partner-built Claude plugin in Anthropic's knowledge-work-plugins GitHub repository.